Deleting a thread's first message in Claude Tag (Claude working in Slack channels) makes Claude stop working in that thread and closes the session, whether or not the thread has replies. Anything Claude already pushed or posted persists. To pick the task back up, start a new thread. Closing archives the session and does not delete it, so the transcript, including the deleted message, stays with the channel's Claude data until that data is deleted.